**`conversation_renamed` and its `new_name` field**

In Claude Enterprise audit logs, `conversation_renamed` records that a conversation has been renamed. It lists one event info field, `new_name`, the new name for the conversation. The related events `conversation_created` and `conversation_deleted` list no event info fields. One limit applies to audit log exports in general: the title and content of chats are not available to be exported, and only their unique identifiers are included.